The Zoom Video SDK for Web has three system requirements, according to the `video-sdk/web` skill in the Zoom plugin for Claude. The first is a modern browser: Chrome 80+, Firefox 75+, Safari 14+ or Edge 80+. The second is a set of Video SDK credentials, meaning an SDK Key and Secret obtained from the Zoom Marketplace. The third is a JWT token, which is a signature generated on the server side.